Content Writer Skills - Automations.app is a plugin listed in the Claude marketplace on claude.com. It bundles 16 Agent Skills, each a packaged capability aimed at a practical content writing task, and the marketplace listing lets a user add the plugin to Claude. Examples of the included skills are content-brief-builder, which produces editorial briefs, and content-fact-check, which audits the claims in a draft.